**Brand new to this. My company signs in to AWS through IAM Identity Center, and I want Claude Code to use Amazon Bedrock, but I have no SSO profile on my laptop. How do I make one, and what will it ask me?**

An SSO profile is the right method for Claude Code when you reach your AWS account through IAM Identity Center. Create it with the AWS CLI:

```bash
aws configure sso
```

You'll be prompted for two values, the SSO start URL and the SSO region. Ask your AWS administrator for them, or look them up yourself under **Access keys** in your AWS access portal. After the profile exists, sign in with `aws sso login --profile=your-profile-name` and set `AWS_PROFILE` to the same name.